**Comparison: which system feeds which part of a `/pre-meeting` document**

The `/pre-meeting` skill in Anthropic's Claude for Financial Advisors plugin builds a client review prep document. The plugin's fictional Miller demo, a sample of that document, notes where each of its first four numbered parts would get data for a real client.

| Part | Where the data comes from on a real client | Named systems |
|---|---|---|
| Client Snapshot | The advisor's CRM | Redtail, Wealthbox or Salesforce |
| Relationship Signals | Meeting notes and CRM notes fields | Zocks for meeting notes |
| Since We Last Met | CRM task list (open items) and email (correspondence) | None named in that note |
| Portfolio Review | Portfolio platform, and optionally the custodian | Orion Connect, Addepar or Envestnet/Tamarac; Schwab as custodian |

The CRM contributes to three of these four parts, in a different way each time. For Client Snapshot it supplies the whole block, which in the sample covers household members, client tenure, assets under management (AUM), accounts, risk profile and upcoming dates. For Relationship Signals its notes fields are used alongside meeting notes, and each signal is cited. For Since We Last Met its task list provides the open items, which the sample lays out in a table with an owner and a status for each.

Portfolio Review draws on investment systems. Performance, drift and flows are pulled from the portfolio platform, while holdings, balances and flows can also come from the custodian. Flows therefore appear in both lists.